# Review comments: token handling in an MCP server

The change under review adds OAuth access token handling to a Model Context Protocol (MCP) server that also calls an upstream API. The comments check it against the MCP authorization specification, version 2026-07-28.

**Comment 1, blocking: the intended recipient is never checked.** The handler accepts a token without confirming whom it was issued for. If an MCP server accepts tokens issued for other resources, an attacker can gain unauthorized access to it or compromise it in other ways. The server MUST accept only tokens specifically intended for itself. It MUST reject tokens that do not include it in the audience claim, the part of a token that names its intended recipients, or otherwise verify that it is the intended recipient of the token.

**Comment 2, blocking: validation follows home-made rules.** Please rework this around the standard. An MCP server MUST follow the guidelines in OAuth 2.1 Section 5.2 when it validates inbound tokens.

**Comment 3, blocking: the inbound token is reused upstream.** The call to the upstream API carries the same token that the MCP client presented. That is token passthrough, and MCP forbids it: the server MUST NOT pass along the token it received from the client. For upstream requests the server may take the role of an OAuth client, and the token it presents there is a different access token that the upstream authorization server issued.

**Requested changes.** Add the recipient check, base inbound validation on OAuth 2.1 Section 5.2, and use an upstream-issued token for upstream calls.